**Performance analysis without SQL or dashboard switching**

Working out what changed in a business's results, and what is driving them, does not have to involve writing SQL queries or moving from one dashboard to another. That is the claim made in the Claude marketplace listing for the Triple Whale plugin. The same listing names three other tasks that users can do this way through Claude: pulling key performance indicators (KPIs), comparing channels and breaking down performance.